`policy_violation_investigation` and `csae_report` are the two Access Transparency reason codes on Claude Platform that describe preserved content, meaning content that Anthropic keeps beyond the standard retention window. The first indicates preservation during a Trust and Safety policy-violation investigation. The second indicates preservation as evidence for a child safety (CSAE) report. Both are values of the `reason_code` field on events in the Compliance API Activity Feed.